**When a slash command runs if a turn is in progress**

If a turn is still running when a slash command is sent, Claude Code 2.1.287 holds the command and executes it once the turn finishes, for every slash command except `/stop`. This timing came together with a change to how replies are delivered: they now reach the session as queued messages. Both behaviors belong to the release's change to `claude agents`.